Lena maintains a hand-made lookup of which employee sits on which team so that she can break Claude usage down by team. On Claude Enterprise, the legacy report `GET /v1/organizations/analytics/user_usage_report` (scope `read:analytics`) supplies this in `rbac_group_id`, the RBAC group (team) that usage is attributed to. The field is populated only with `group_by[]=rbac_group_id`. It uses the tagged `rbac_group_...` spelling that the activity resources use, so a team has one ID across resources and a returned value works directly as a filter:

```bash
curl -G https://api.anthropic.com/v1/organizations/analytics/user_usage_report \
    -H "Authorization: Bearer $ANTHROPIC_API_KEY" \
    -d 'starting_at=2026-09-01T00:00:00Z' \
    -d 'rbac_group_ids[]=rbac_group_012rppKaSVsmTo6NqRDXQXNF'
```

In grouped results, a null value is the single unassigned row, covering users in no group on that UTC day. Users in several groups count fully in each group. New integrations should use `GET /v1/organizations/analytics/usage`.